**I've always treated the `signature` on a thinking block as opaque noise. Does it have anything to do with these prefix check failures?**

It holds the baseline for the check. When a model with preserved thinking, such as Claude Sonnet 5.6, produces a thinking block, it records a fingerprint of the block's prefix in `signature`. The prefix is `system`, `tools`, and every earlier message. When you send the block back, the Claude API compares what precedes it in the current request with that recorded fingerprint. Each block is measured against its own record, and your previous request plays no part. Sending the same edited history twice therefore doesn't help: the block still differs from what was recorded when Claude produced it.